**Claude Tag only showed me one routine. Where are the others?**

*"I asked Claude in a Slack thread what recurring jobs it has, and it named one. I know our channel has at least four."*

The thread is the likely cause. When you ask Claude Tag in plain language from inside a thread, it starts with the routines (standing jobs) belonging to that thread and may skip the channel's others. There are two ways to get the full list. Ask for "every routine in this channel", or send the command:

```text
@Claude !scheduled
```

That command returns the channel's routines no matter where in the channel you send it, threads included. The ordinary question "what routines do you have set up in this channel?" also lists them, with that same caveat inside threads.